**I thought files in `.claude/rules/` were lower priority than CLAUDE.md and only loaded when needed. Is that how Claude Code treats them?**

Not for ordinary project rules. A rule with no `paths` frontmatter (the field that scopes a rule to matching files) loads at launch, and it has the same priority as `.claude/CLAUDE.md`. Moving an instruction from that file into an unscoped rule neither demotes it nor delays it.

On-demand loading does apply when the rules folder belongs to a subdirectory. A subdirectory's `.claude/rules/` files load on demand, the same way that subdirectory's CLAUDE.md does, which is once Claude reads, writes, or edits another file in that subdirectory rather than at session start.